**Apply to and Tool policy for custom connectors in Claude for Government**

Apply to and Tool policy are two settings an administrator fills in while adding a connector for the agency's own system in Claude for Government. Apply to selects the products that receive the connector, for example Claude Desktop only. Tool policy is where unwanted tools are switched off before the connector is saved. Leaving a tool allowed does not remove the prompt: members are still asked before Claude uses it.